Rafael, an open-source contributor, has two ideas about how users hand files to Model Context Protocol (MCP) servers. One adds an optional piece to the specification, and the other would break existing behavior. He needs to know whose agreement each one requires.

The MCP File Uploads Working Group assigns authority by decision type. Technical design within the group's scope is settled by working group consensus. An additive spec change, like Rafael's first idea, needs working group consensus followed by Core Maintainer approval. A breaking or fundamental spec change, like his second, needs consensus, Core Maintainer approval and wider review as well. If either idea reaches beyond what the group is chartered to do, that is a scope expansion, and it requires Core Maintainer approval.